**It called my tool once, then stopped**

*Turn one: Claude calls `get_weather` for San Francisco. Turn two: the user asks "so how warm is it there again?" and there's no call. Bug? Using `claude-opus-5-6`, no `tool_choice` set.*

That fits the default. Without a setting, the Messages API uses this `tool_choice`:

```json
{"type": "auto"}
```

Under `auto`, Claude decides afresh on each turn whether to call a tool or respond directly. It makes a call when two conditions hold: the request maps to the capability in the tool's description, and the answer isn't already in context. On turn one both were true. On turn two, the temperature was already in the conversation as a `tool_result`, so the second condition failed and Claude answered from what it had.